# How to verify prompt caching in a commerce agent

These steps follow the commerce-prompt-caching skill of Anthropic's commerce-builder plugin, for agents built on the `anthropics/commerce-agents` reference packages.

1. **Carry three checks in your tests.** The repository has them in three files, and the skill says a deployment's tests carry the same three.
   - `tests/test_role_registries.py` builds each role's prompt and tools twice and compares the bytes, checks the cache marks, and confirms that non-prompt settings change nothing.
   - `commerce-common/tests/test_prompt_assembly.py` covers the block builders, the context clock, the rolling marker (the cache breakpoint on the newest persisted message) and the cases where that marker is skipped.
   - `tests/test_turn_loop.py` pins both the shopping and the merchant loop to the same blocks, marker and clean history.

2. **Read the counters for a turn.** `turn_complete` carries `usage` and `elapsed_ms`. The usage is the sum of the turn's calls, produced by `usage_totals` in `commerce_common/turn.py`.

3. **Read the counters for a single call.** `log_model_call` writes one line per call with the same counters and that call's own time, on `shopping_agent_runtime.orchestrator` and `merchant_agent_runtime.orchestrator`. If a conversation's second turn shows zero cache reads, the prefix changed.

4. **Run one three-turn conversation in the deployed environment.** Look at the usage of turns two and three. A proxy or retry layer that rewrites requests becomes visible here and nowhere else.

5. **Chart four counters per config version.** They are cache reads as a share of input, `elapsed_ms`, rounds per turn, and blocked `tool_result` events by gate.